**Q: My old eval runs store raw Claude API content blocks and `usage` per call, in a folder layout of my own. Any route into the hill-climb viewer?**

An adapter gets you there, provided you have the full `/claude-api hillclimb` viewer (`build-report.mjs`), since this is a full-viewer feature. For a run directory of a different shape, you write a small adapter, typically a few dozen lines, that follows the report schema shipped with the claude-api skill. It has three jobs:

1. Assemble `Turn[]`, the transcript turns, from your raw content blocks.
2. Compute `RepResult.perf`, the performance figures, from `usage`.
3. Declare your metrics.

You then hand the adapter to `render()` directly. The content blocks and `usage` that you already store are the raw material for the first two jobs.